The wrong answers that worry a career coaching app's developer are the confident ones. Job seekers ask about well-known developer tools, and Claude Fable 5.1, at `low` effort, describes them fluently from memory without touching the search tool. Her homemade rule, "search if unsure," doesn't cover tools the model feels it knows.

Anthropic's search-verification prompt for Claude Fable 5.1 closes that gap. Its last sentence says that familiarity is no reason to skip a search, because partial background is what makes a stale answer sound authoritative. Recognizing a name differs from knowing its current state. She puts the full text in the system prompt:

```text
When a query centers on a name you do not confidently recognize, or recognize from a fast-moving area like AI models and developer tools where the landscape shifts within months, the name itself is the thing to verify: search before answering, and include the name as the user wrote it in at least one query alongside any reformulations. This holds even when you have some background on it — partial background is exactly what makes an out-of-date answer sound authoritative, so familiarity is not a reason to skip the search.
```